In a Cowork session on the desktop, the `!` command lines in a skill from your claude.ai account don't stay as written. Claude Code swaps each one out, just as it does for any skill you supply there, while the rest of the body acts the way a local skill's body would. The text left where each command line stood is the `disableSkillShellExecution` placeholder.